**Published key fingerprints and the limit of what a signature proves**

Published key fingerprints are Anthropic's list, kept outside the API, of the keys that sign checkpoints for the Access Transparency transparency log (beta, Compliance API). A valid signature from a listed key proves that Anthropic's transparency log service produced the checkpoint. The link to a particular organization comes from elsewhere: the origin line within the signed checkpoint. For that reason a verifier compares the line with an origin that it derives itself, `axt.anthropic.com/<organization UUID>`.